On a Monday morning, a support engineer finds that her team's Claude Code plugin keeps failing against their ticketing backend. Some calls return numbered errors and others hang until they give up. The plugin reaches the backend through an HTTP MCP (Model Context Protocol) server.

The plugin-dev toolkit's server types reference (anthropics/claude-plugins-official) ties each status code to a response:

- 401: check the authentication headers.
- 403: verify permissions.
- 429: implement rate limiting.
- 500: check the server logs.

A 401 therefore sends her to the `headers` object in the server's configuration, while a 500 sends her to the server's own logs. For the calls that hang, the reference gives three steps for timeout issues: increase the timeout if needed, check server performance, and optimize the tool implementations.